**Q: Running an authorization server for MCP. Any rules on token lifetime or refresh tokens?**

Two rules apply, with different strengths, in the Model Context Protocol (MCP) authorization specification, version 2026-07-28. First, authorization servers SHOULD issue short-lived access tokens, because a brief lifetime reduces the impact of a token that leaks. Second, for public clients, authorization servers MUST rotate refresh tokens as described in OAuth 2.1 Section 4.3.1, "Token Endpoint Extension". Short-lived access tokens are therefore a recommendation, while refresh token rotation is mandatory whenever the client is a public client. Both measures address token theft, in which an attacker uses stolen tokens to reach protected resources with requests that look legitimate.